A new research associate, Daniel, must blend three valuation approaches and has no idea how much each should count. The valuation-methodologies reference of the initiating-coverage skill, found in the equity-research plugin of Anthropic's anthropics/financial-services repository, gives typical weights with a reason for each.

Discounted cash flow (DCF), which values projected future cash flows, typically gets 40-60%; it captures fundamental value but assumes the projections are accurate. Trading comps, based on how similar public companies are valued, typically get 25-40% and reflect current market sentiment. Precedent transactions, based on prices paid in M&A deals, typically get 15-25%, since they are less relevant unless M&A is likely. The reference's own illustration uses 50%, 30% and 20%, each inside its range. These ranges are typical values that the reference expects analysts to adjust for the company and the market.